A revenue operations manager at a software company must show how Q4 revenue moved from plan to result, and she has no charting tool available. She needs the steps laid out in plain characters.

For this case, the variance-analysis skill in Anthropic's finance plugin tells Claude to present the waterfall, a step-by-step bridge from one value to another, as text. The starting amount sits at the top, each driver takes its own line marked [+] or [-] with a signed amount, and the ending amount sits at the bottom. The skill's example:

```
WATERFALL: Revenue — Q4 Actual vs Q4 Budget

Q4 Budget Revenue                                    $10,000K
 |
 |--[+] Volume growth (new customers)               +$800K
 |--[+] Expansion revenue (existing customers)      +$400K
 |--[-] Price reductions / discounting               -$200K
 |--[-] Churn / contraction                          -$350K
 |--[+] FX tailwind                                  +$50K
 |--[-] Timing (deals slipped to Q1)                 -$150K
 |
Q4 Actual Revenue                                    $10,550K

Net Variance: +$550K (+5.5% favorable)
```

The last line states the net variance in dollars and percent and labels it favorable or unfavorable.